Image support is among the key features of the MCP connector, the beta Claude Platform feature for connecting the Messages API to remote Model Context Protocol (MCP) servers without a separate client. The connector can get images from MCP tools. Charts and screenshots are examples of the kind of image that a tool on a connected server can supply this way.